`urls`, part of each authorization server entry for workload authorization grants (beta, per-agent OAuth access tokens) in self-hosted Claude Managed Agents, is no barrier on where MCP requests go. A person who can save an agent or start a session can direct those requests at any path on an allowed host and port. Never allow a port on which a service trusts requests from your network. Get confirmation from both the authorization server's owner and the MCP server's owner, before allowing hosts, that no port needed for grants runs such a service. Without both confirmations, stop: the standard steps don't cover that case.